A DevOps contractor must decide where a big repository copy should live so that Claude Code sessions start quickly. His client's developers dispatch sessions directly, and some sessions also come from Claude Tag channels.

Claude Code self-hosted environments, in public beta on Team and Enterprise plans, offer two homes for a pre-warmed clone, which runners (the processes executing cloud sessions in your network) reuse from `<base-dir>/<repo-owner>/<repo>`. The first is the runner image: build the clone at that path, and every fresh container starts warm without reusing a disk. The second is a persistent volume that `--base-dir` points at, on runners pre-locked to one user's account with `--lock-to-account`, so the disk only ever serves that account.

A pre-locked runner never picks up Claude Tag channel sessions, so the volume option doesn't apply to runners that serve them. For those runners he builds the clone into the image.